# How to export prompts and responses from the Claude API with a Console destination

A destination is where the Claude API sends its OpenTelemetry spans, the records of individual steps such as model requests and tool uses. Each destination has a content mode that determines whether those spans contain model prompts and responses. Follow these steps when you want to read full conversations, explain a failed or slow run, or turn real traces into evals. Full content is the mode for those jobs: it has everything that the default Metadata only mode has, with prompts and responses added.

1. **Add a destination in the Console.** The content mode is picked at this point.
2. **Set Span content to Full content.**
3. **Decide whether the size limit needs changing.** In Full content mode, the default allowance is 0.75 MB of content per span. A 200k-token context window of English text fits in that, and the figure is below the 1 MB request limit found in many observability platforms and proxies. If you selected a partner platform as the **Provider**, the Console applies a limit which that platform accepts.
4. **To use another limit, open Advanced in the Traces section** and fill in **Maximum content size in MB**.

These steps configure one destination. Any other destination keeps its own mode, and so does each Anthropic SDK client in your application. If you also use SDK tracing and want prompts and responses in the SDK's spans, choose the `content` mode when you configure that client, since the default is `metadata_only`.